# Troubleshooting: an MCP server loses its state between tool calls

**Symptom.** A Model Context Protocol (MCP) server keeps application state, such as a browser instance, in the MCP session. It seems to work over the stdio transport, but with some clients the state vanishes or appears in unrelated conversations.

**Known case.** SEP-2567 (created 2026-03-11, status Final) cites microsoft/playwright-mcp#1045 from September 2025. There the Playwright MCP server's author reported that ChatGPT and Claude.ai both closed the session after each tool call, which dropped the browser state.

**Diagnosis by client type.** The client behavior below is what SEP-2567 reported at the time.

- *State is gone on the very next call.* The client opens a session per tool call, so the state is destroyed before the following call arrives. ChatGPT worked this way, and Claude.ai had done so until shortly before the proposal.
- *State leaks between chats, then disappears on restart.* The client holds one session from application launch until the process ends, as most desktop and IDE clients did. Every conversation in the window shares the state.
- *State follows the page load.* Web clients typically created one session per page load.
- *State is missing after the app restarts.* This happens with any client that does not resume sessions.

**Why stdio seemed fine.** Servers that appear to use session state successfully are usually stdio servers relying on process lifetime. SEP-2567 points out that this lifetime belongs to the transport and not to the protocol.

**Fix.** SEP-2567 removes sessions and leaves explicit state handles as the way to carry state across calls. A handle is an identifier that the server mints and the model passes to later calls. A browser server exposes `create_browser()`, which returns a `browser_id`, and subsequent tools take that ID. Handles are a tool-design pattern with no schema or wire format.